**`form_input` targets references, never coordinates**

`form_input`, part of the browser use tool (`browser_toolset_20260801`) on the Claude API, writes a value straight into a form element. Its `target` is a `RefTarget`, meaning a reference to an element such as the `[ref_2]` tags that `read_page` and `find` return; a pixel position isn't accepted here. The `value` input can be a `string`, a `number` or a `boolean`. Checkboxes take a `boolean`. A select takes either the option's value or the text the option displays. An optional `tab_id` picks the tab, and the active tab is used when it is absent.